How many input tokens per minute, how many output tokens per minute, for how long, and on which model version: these four terms together define an organization's prioritized capacity on the Claude API. Anthropic calls the agreement that contains them a Priority Tier commitment. Input and output are stated as separate per-minute amounts, alongside the duration and the named model version. New commitments of this kind cannot be purchased, so the four terms matter to organizations whose existing contract is still running.